The login email address is what Claude files chats and projects under. Account migration can't transfer chats between different email addresses, and the address on an account can't be changed. Creating a Team plan requires a work email, so a person who had been using another address, such as Gmail, won't find their earlier chats in the organization. Those chats and any subscription stay unchanged in the personal account, reachable by logging out and logging in with the earlier address.